**Which Agent SDK recipe calls for a GitHub token and Docker**

A running Docker installation and a GitHub Personal Access Token make up one setup step in Anthropic's Claude Agent SDK cookbook (`claude_agent_sdk` in claude-cookbooks). The token should be a "Fine-grained" one left at its defaults, which means public repos and no account permissions. It goes into `.env` like this:

```
GITHUB_TOKEN="<token>"
```

This step is written for readers who plan to work through recipe 02, the Observability Agent.